**Design note: keeping a saved repository list in sync with a Claude Tag Bundle**

*Context.* A service stores the desired GitHub repositories for a Bundle and pushes them with Update Bundle Repositories in the Claude Tag API (beta, Claude Enterprise organizations only). The request accepts the write access list, the read-only list, or both.

*Decision 1: read and merge before every push.* Sending a list deletes whatever it omits, and that includes entries that people added in claude.ai. The service fetches the current list and merges in the entries to keep.

*Decision 2: compute additions against a fresh read.* The API treats an entry as added when a current read doesn't return it in the same list. A name remembered from an earlier read qualifies, as does narrowing `acme/*` to `acme/api`. Additions must sit in a connected GitHub organization, and single repositories must be reachable by the GitHub App.

*Decision 3: don't assume that a push refreshes names.* The name a Bundle stores for a repository dates from the last change to its list, and it influences when the API accepts a former name. These requests leave stored names as they are:

- One that changes nothing.
- A removal-only one, when the organization stores data outside the US.
- A removal-only one, when the organization uses, might use, or couldn't be checked for a customer-managed encryption key (CMEK).

*Decision 4: treat reused names as a special case.* Suppose the Bundle's `acme/api` becomes `acme/api-v1` and another repository claims `acme/api`. A write access list of `["acme/api"]` gets `repository_renamed`, `["acme/api-v1"]` is a no-op, and the pair grants both. Switching to the new repository alone takes two requests: the pair, followed by `["acme/api"]`.